One JWT authentication pattern serves both sides of a Zoom co-browsing session, even though the two sides are wired in by different integration methods. Neither side is exempt from needing a JWT token. The person sharing the browser is the customer, and the support staff member watching or helping is the agent. This is the two roles architecture of the Zoom Cobrowse SDK, as laid out in the zoom-cobrowse-sdk reference skill in Anthropic's knowledge-work-plugins repository.